The **Errors** tab belongs to the interactive panel that the `/plugin` command opens inside a running Claude Code session. Every entry on the tab has two parts: an error message and a guidance line that goes with it. When a plugin is installed and its skills, hooks, or servers still aren't working, read this tab after confirming under **Installed** that the plugin is listed and enabled.